Several administrators share the job of managing Claude's Slack access at a university lab, and Olivia Zhang keeps a separate spreadsheet explaining what each access set is meant for. The spreadsheet keeps drifting out of date.

That note can live on the object itself. In the beta Claude Tag API, each access set is a Bundle, and Create Bundle (`POST /v1/organizations/claude_tag/bundles`) accepts an optional `description` stating what the Bundle is for:

```json
{
  "display_name": "Genomics lab",
  "description": "Access for the sequencing pipeline channel."
}
```

The text may run to 2,000 bytes of UTF-8. White space at the start and end is stripped. If Olivia sends null or a blank string, the Bundle has no description, and the returned `description` field is null.